Update Claude Code Managed Settings Configuration is an endpoint in the beta organization section of the Claude API. It is called with the `POST` method:

```
POST /v1/organizations/claude_code/managed_settings/configuration
```

The endpoint changes the organization's Claude Code managed settings mode, its RBAC Group order, or both. Whichever of these it changes, it does so in one atomic write.